Every night, Rafael's data-cleanup agent asks for approval to use tools while no one is at the keyboard. He wants his own code to see those requests, including which helper agent raised them.

The `PermissionRequest` hook event in the Python Agent SDK (`claude-agent-sdk`) lets hooks handle permission decisions programmatically. His async callback receives a `PermissionRequestHookInput` with `tool_name` (the tool requesting permission) and `tool_input` (its input parameters). The optional `permission_suggestions` list holds suggested permission updates from the CLI. The optional `agent_id` and `agent_type` are present when the hook fires inside a subagent. Rafael begins with a callback that only prints what arrives.

```python
from typing import Any
from claude_agent_sdk import ClaudeAgentOptions, HookMatcher, HookContext


async def inspect_request(
    input_data: dict[str, Any], tool_use_id: str | None, context: HookContext
) -> dict[str, Any]:
    print(input_data["tool_name"], input_data["tool_input"])
    print(input_data.get("permission_suggestions"), input_data.get("agent_id"))
    return {}


options = ClaudeAgentOptions(
    hooks={"PermissionRequest": [HookMatcher(hooks=[inspect_request])]}
)
```